# Design note: what a proxy or gateway owes auto mode's server-side review on self-hosted Claude Code runners

In a Claude Code self-hosted environment (public beta, Team and Enterprise plans), a proxy or gateway may stand between your runners and the model provider. Auto mode's server-side classifier review depends on that hop: model requests ask for the review, and results come back. The design requirement is that the proxy or gateway pass both the review request and the results through.

A hop that breaks this requirement shows itself in several ways on Claude Code v2.1.341 or later, which the check needs on both the runner and the session.

**An explicit reason.** The runner's `auto mode server check` line, whose wording can change in any release, ends `off reason=network_or_provider`. Fix the pass-through. A deployment with no proxy or gateway has nothing to reconfigure, so its operator should report an issue to confirm whether the provider and region have the review.

**A warning.** A `[runner:warn]` line containing `auto mode's server-side safety check` means that a model request asked for the review and either failed or returned without it. The line prints advice, which you should follow.

**Silence.** A proxy or gateway that rejects requests asking for the review can fail the session's turn with no warning in the runner's log. When a test turn dies before its command runs and no check line appears, investigate rejections at the proxy or gateway.

**A variable of your own.** `off reason=betas_off` points to `CLAUDE_CODE_DISABLE_EXPERIMENTAL_BETAS`. Order matters here: the proxy or gateway should accept beta features before you remove the variable from wherever it is set. If you see `betas_off` while that variable isn't set, report an issue.